`run_agent` is the single Python function that runs any agent in the Claude Cookbook's async multi-agent orchestration recipe:

```python
async def run_agent(
    hub: Hub,
    name: str,
    system: str,
    first_user_turn: str,
    tools: list = None,
    extra_dispatch=None,
    max_turns: int = 20,
) -> str:
```

It is a standard tool-use loop over `client.messages.create` with `max_tokens=2048`. Calls to `send_message` and `wait_for_message` are dispatched against `hub`, the shared message hub. Other tools are routed through async handlers in the `extra_dispatch` dict. A tool with no handler gets the result "error: no dispatch for {tool name}".